**Delete chat (Compliance API)**

Delete chat is the endpoint in Anthropic's Compliance API that removes a chat identified by `claude_chat_id`:

```
DELETE /v1/compliance/apps/chats/{claude_chat_id}
```

The deletion is permanent and extends beyond the chat record itself: all messages and files associated with the chat are deleted along with it. This is a destructive operation, and it cannot be undone.